**Q: My validator expects `typ: JWT`, as it does for everything else, and grants from self-hosted Claude Managed Agents don't match. What value belongs there?**

For a workload authorization grant, the JWT that a self-hosted deployment signs and trades for an access token, the `typ` header must be `oauth-wag+jwt`. The value follows the Workload Authorization Grant draft specification, so check for exactly that string.

The signature has its own rule: it must be `RS256`, `ES256`, `ES384`, or `ES512`, and it must verify under the key set that your authorization server trusts for the grant's `iss`. To test this, submit a grant or client assertion that you signed yourself. It must fail on its signature.